**Architecture decision record: how a travel-booking app receives output from Claude**

*Context.* The app calls the Claude Messages API for three workloads: a chat window, an agent that fills in booking tool calls while the traveler waits, and a large nightly job that rewrites hotel descriptions. Deployments run on the Claude API and Amazon Bedrock, and Microsoft Foundry is under consideration.

*Decision 1: the chat window streams.* Message streaming, which delivers a response incrementally, is available on every Claude model. It is supported on the Claude API, Amazon Bedrock, Amazon Bedrock (`bedrock-runtime`), Claude Platform on AWS, Claude Models on Google Cloud (both Anthropic managed and Google managed) and Microsoft Foundry, so none of our target platforms rules it out. One caveat is recorded: the `bedrock-runtime` endpoint does not stream plain server-sent events (SSE), so client code for that endpoint must not assume plain SSE.

*Decision 2: evaluate fine-grained tool streaming for the booking agent.* The traveler waits while Claude produces tool input. Fine-grained tool streaming sends tool input JSON without buffering it on the server, which lowers latency.

*Decision 3: the chat parser handles thinking events.* When Claude's thinking output is streamed, it arrives through `thinking_delta` and `signature_delta` events, and the parser must recognize both.

*Decision 4: the nightly job uses batch processing.* Nobody reads the rewritten descriptions as they are generated, and the volume is high. Batch processing runs large numbers of requests asynchronously and fits work that needs no real-time response.

*Consequences.* We maintain two paths, a streaming path for the chat window and booking agent and a batch path for the nightly job.